A retailer's support channel uses Claude in Slack heavily, while dozens of other channels use it occasionally. The administrator wants a ceiling for the whole company, a modest allowance for ordinary channels and a larger one for support.

Claude Tag has a spend limit for each of those needs, all at `claude.ai/admin-settings/usage/claude-tag`:

* **Organization-wide limit.** Caps total Claude Tag spend across every channel.
* **Default spend limit.** Applies to each channel that doesn't have its own limit.
* **Per-channel limits.** Set on any channel from its row in the per-channel spend table, in addition to the organization limit.

She sets the organization-wide limit, picks a default for ordinary channels and gives the support channel a higher figure from its row. The support channel doesn't need its own scope to take a limit. The organization-wide limit still applies to its spend.